Exploring dataset content and looking into mastered entities are skills of Informatica's CLAIRE discovery agent, its agent for data exploration in IDMC. Those skills reach other AI agents by way of an MCP (Model Context Protocol) server that wraps the CLAIRE agent. That server is listed in the Claude marketplace under the name Informatica Data Exploration.